**Which kinds of tool can run while the agent carries on?**

A game studio's build agent on Claude Managed Agents uses built-in tools, an issue tracker connected through MCP, and a custom tool that bakes lighting. The developer wants conversation to continue during slow work and suspects that only some of these tools would qualify, or that the studio would need its own server to coordinate them.

With async tools (beta, on select models), calls to all three kinds, built-in, MCP and custom, can run while the agent continues. In a session created with `async_tools` set to `{"type": "enabled"}`, the agent can't call any of them directly. It writes short scripts that make the calls, and Anthropic's servers run those scripts.

The studio doesn't host the scripts. Its client still has to answer each call that needs a confirmation or a result from the application when that call's event arrives.